A Claude Code mod, code belonging to a plugin, that wants a JSON reply from a model passes `schema` to `$.model.complete`, and one that wants extended thinking passes `thinking`. The result says which model answered. A mod that would sooner read the completion in pieces while it is being written calls `$.model.stream`. These additions all belong to Claude Code 2.1.333.